**Q: Does Boris Cherny think engineering teams have to give up quality to move faster?**

No. In his "Office Hours with Boris Cherny" conversation with Spotify's Niklas Gustavsson, Cherny, the creator of Claude Code at Anthropic, said the trade-off between reliability and quality on one side and speed on the other feels to him "kind of like a false dichotomy." His argument was that going faster requires automating quality practices so that they are better encoded. They should not be held in someone's head. They should sit in a skill, a CLAUDE.md file or some set of instructions, so that the practice becomes something Claude can do. Cherny said this encoding is ultimately what lets a team go faster.